**Can I draw a text label onto video frames with the Zoom Video SDK for Web?**

Yes. The SDK's `VideoProcessor` class lets an app intercept video frames and modify them for custom effects. You subclass it and implement `processFrame(input, output)`. Inside, get a 2D context from `output`, copy the incoming frame with `drawImage`, paint your overlay, and return `true`. The video-sdk/web skill of the partner-built Zoom plugin in Anthropic's knowledge-work-plugins repository shows this in a file named `video-processor-worker.js`, writing the word "Live" in white:

```javascript
// video-processor-worker.js
class MyVideoProcessor extends VideoProcessor {
  processFrame(input, output) {
    const ctx = output.getContext('2d');
    ctx.drawImage(input, 0, 0);

    // Add overlay
    ctx.fillStyle = 'white';
    ctx.font = '24px Arial';
    ctx.fillText('Live', 20, 40);

    return true;
  }
}
```